**Q: Where is the format defined for vocabulary, misconceptions and look-fors in a science `lesson.json`?**

In `references/lesson-json.md`. The `k12-lesson-plan-creation` skill, in Anthropic's anthropics/k12-teacher-skills repository, maps science content into a file called `lesson.json`, and its science mapping says that three fields follow the schema in that reference file:

- `shared.vocabulary`
- `shared.misconceptions`
- `shared.look_fors`

In a science plan, vocabulary covers the terms the lesson introduces, misconceptions covers anticipated student ideas, and look-fors are student behaviors the teacher watches for. The science reference file, `references/science.md`, spells out the shape of other fields such as `shared.anchor_task`, but for these three it defers to the schema.